For clean and contemporary grayscale, Anthropic's theme-factory skill offers Modern Minimalist. Natural and grounded earth tones go by the name Forest Canopy, while a rich and warm autumnal palette is Golden Hour. Warm and vibrant sunset colors are called Sunset Boulevard, and the professional and calming maritime theme is Ocean Depths. The descriptions are the skill's own, and these five are among its 10 pre-set themes in the GitHub repository anthropics/skills.